The process-letter skill in the Investment Banking plugin of Anthropic's anthropics/financial-services repository distinguishes four sell-side M&A letter types. The initial process letter is sent with the teaser or the Confidential Information Memorandum (CIM) to outline the process and the requirements for an indication of interest (IOI). IOI instructions give specific requirements for first-round indications of interest. The second round or final bid letter tells buyers how to submit binding offers after diligence. The management meeting invitation sets out logistics for in-person management presentations.